Soft deletion of retained data in a customer-held Enterprise Frontier Safeguards (EFS) bucket on Amazon S3 belongs to a role that cannot remove an object version, since it has `s3:DeleteObject` but lacks `s3:DeleteObjectVersion`. That role also reads and writes in `slab/`, `media/` and `slab-manifest/`, including under `safeguards-data/`, fetches inventory reports, inspects bucket configuration, and reaches the KMS key via S3. A reviewer will notice `s3:ListBucketMultipartUploads`, unused by Anthropic at the time of writing and granted ahead to spare an update. All of these permissions make up the Terraform policy `anthropic-maintenance`.